A developer of a pet-supply order bot has already cached his prompts and moved to Claude Sonnet 5. His manager expects another round of savings from automated tuning, and he needs to set expectations.

The Claude API skill's `hillclimb` command searches effort, model and prompt changes, and it can finish without adopting any. Anthropic's second tau2-bench retail search started from Claude Sonnet 5 at default effort with caching on, scoring 79.5% at $0.062 USD per task. That search had a quality floor of 78.9% (45 of 57 held-out tasks) and a cost gate requiring a 15% saving. It tried `low` effort, two prompt edits, and both together. Each scored 77.2%, below the floor, and saved between 10% and 14%, below the gate. The search kept nothing. His own run may likewise leave the current configuration in place.